**Q: Cell counter output to ASM. Which schema, which fields?**

The ASM schema overview in the instrument-data-to-allotrope skill, part of Anthropic's bio-research plugin, gives `cell-counting/REC/2024/09/cell-counting.schema.json` as the Allotrope Simple Model (ASM) schema for cell counting. It lists five key fields:

- `viable-cell-density`, in cells/mL
- `viability`, as a percentage
- `total-cell-count`
- `dead-cell-count`
- `cell-diameter-distribution-datum`

In the overview's example of related measurements, the first two fields appear with a value and a unit:

```json
{ "viable-cell-density": {"value": 2.5e6, "unit": "(cell/mL)"} },
{ "viability": {"value": 95.2, "unit": "%"} }
```